Before a session is archived, the Abo Fles plugin from the Claude marketplace can have each `Close:` rule, plus every decision or standing rule said in chat, judged against the memo. That judging belongs to the `abofles-close` agent. Earlier steps write Now and memory and run the evidence inventory, `memo.py close-check`. The command for this whole close check, per the listing, is:

```
/close
```